After seeing rate-limit errors in her test suite, an engineer building an invoice-extraction tool on the Claude API wrapped the call in a loop that tries again immediately on any failure. The next evaluation run cost more than she expected, and it collapsed partway through anyway.

Her workaround is worse than having no retries. An eval runner that never retries turns 429 and 529 errors into spurious failures. A zero-delay retry loop does more damage: it multiplies cost invisibly, and it can turn a single 429 into a torn-down batch.

She should replace the instant loop with jittered backoff, which is a randomized wait between attempts, and put a cap on how many attempts a request gets. Writing the attempt count onto each result row then brings the extra calls into view in the data.